Approval from Anthropic has to come first: a company without it has no way to switch on Enterprise Frontier Safeguards (EFS, currently in beta). Which instructions lead there depends partly on who prompted the request. If the request came from a software vendor, the standard application is the wrong starting point, and the process to use is the one titled "Apply from a vendor's link."